**Q: I'm pretty new to all this and was browsing the Claude marketplace. The Chattermill plugin mentions a skill of some kind. I think it has something to do with filters and linking back to the app? Did I read that correctly?**

You did, and there is a third topic as well. The skill is called chattermill-best-practices, and according to the plugin's listing it covers three areas: discovery, filters, and deep links back into the Chattermill app. It is included in the Chattermill plugin, which connects an AI agent to Chattermill customer feedback. The same plugin also contains the Chattermill MCP server, which you sign in to with your Chattermill account.